**I already went through the 4D Framework. Is Claude Academy's AI Capabilities and Limitations course just the same material again?**

No, the two look at the collaboration from opposite ends. The 4D Framework, also called the AI Fluency Framework, is about you: it teaches a person how to collaborate with AI. The Claude Academy course AI Capabilities and Limitations turns the question around and teaches how AI is able to work with a person.

If what you want is to build your own skills as a collaborator, the 4D Framework covers that. If you want a mental model of the machine and of the properties that shape what it can do for you, that is the job of AI Capabilities and Limitations.